**Q: New to helpdesk software here. What comes with Chatway's helpdesk, the one behind the Chatway plugin for Claude?**

Four features are named in the Claude marketplace listing for the "Omnichannel Customer Support - Chatway" plugin. By that listing's account, Chatway's customer service helpdesk includes a built-in AI chatbot, ticketing, automations and mobile apps. The listing attributes these to Chatway's helpdesk itself, while the plugin is presented as a way to manage omnichannel customer support in Claude with Chatway, replying across website live chat, WhatsApp Business, Facebook Messenger, Instagram DMs and email from one shared inbox.